**Q: We're on a Claude Team plan. I figured that once our Console org is merged under it, we could at least use SCIM on the Console side. Correct?**

No. A Claude Console organization that is merged with a Team plan's parent organization (the entity storing shared single sign-on settings) has no access to SCIM provisioning. SCIM can be enabled only by Enterprise plan organizations and eligible Console organizations, and Team plans don't have it. Provisioning methods determine how users get added to your organization, and you choose one after single sign-on (SSO) is configured. The other two methods, Invite only and JIT, are available to Team plan, Enterprise plan and Console organizations alike, so those are your options.